**Which settings decide where Claude Desktop is allowed to run Claude Code?**

Two keys in Claude Code's managed settings do this, and you deploy them to each user's computer. `sshHostAllowlist` limits SSH sessions, which run Claude Code on a remote machine, to hosts that you approve. `disableDesktopLocalSessions` turns off local sessions, the ones that run Claude Code on the user's own computer; it needs Claude Desktop v1.37937.0 or later. Use either key alone or both together:

```json
{
  "disableDesktopLocalSessions": true,
  "sshHostAllowlist": ["dev.example.com"]
}
```

This applies to users who sign in to Claude Desktop with a Claude account. With a third-party provider, SSH sessions are off by default and `sshHostAllowlist` can turn them on.